**Briefing: what a Rivet upgrade review covers**

*Subject.* The Zoom plugin for Claude, a partner-built plugin in anthropics/knowledge-work-plugins, includes a rivet-sdk skill with guidance on upgrading the `@zoom/rivet` package.

*Three checks at once.* According to that skill, an upgrade is handled as three parallel checks rather than a single one. A team reviews what changed in the `@zoom/rivet` package release, what changed in the underlying Zoom API and event payloads, and what changed in the Marketplace app config and scopes.

*Where version information comes from.* The skill lists three signals. Locally, `package.json` holds the `@zoom/rivet` package version. The TypeDoc pages under `zoom.github.io/rivet-javascript` show Rivet's modules, classes and type aliases. Changelog updates appear at https://developers.zoom.us/changelog/.

*What has to be confirmed again.* The last two items on the skill's safe upgrade checklist both begin with the word "Revalidate". One concerns authorization: the OAuth install/callback flow and the persistence of tokens are checked again. The other concerns routing: the per-module port and the `/zoom/events` mapping are checked again. In the checklist's own words, these items are "Revalidate OAuth install/callback flow and token persistence" and "Revalidate per-module port and `/zoom/events` mapping."